New to a team that makes a garden-layout planner, a junior developer is told to let the API condense long design chats while recent reasoning stays usable. He copies the summarizing parameter but does not see why the call also takes a list called `betas`.

The feature, compaction and preserved thinking, is in beta on select models such as Claude Opus 5.5. Beta headers are how developers reach experimental features and new model capabilities before those become part of the standard Claude API. The one required here is `compact-2026-09-04`, and the Python SDK passes it through `betas` on a Messages API call:

```python
summary = client.beta.messages.create(
    model="claude-opus-5-5",
    max_tokens=16000,
    betas=["compact-2026-09-04"],
    messages=history[:2],
    compaction={"type": "summarize"},
)
```

Setting `prefix_mismatch_behavior`, which decides what happens to thinking that fails its check, needs a second beta header, `thinking-binding-controls-2026-08-01`.